To make a second model "safe", the team behind a meal-kit support agent builds a trimmed history for it. That workaround is unnecessary and can add real edits. When preserved thinking on the Claude API reports `model_binding_mismatch`, the current model simply cannot read thinking that another model wrote.

The fix has two steps. First, every model receives the same `messages`. The one exception is a model that rejects `role: "system"` messages, which gets the list without them, as in this plain Python:

```python
to_send = [m for m in messages if m["role"] != "system"]
```

Second, the team makes a routing decision. It can pin each conversation to the model that produced the thinking, so the reasoning stays usable. Or it can keep routing and accept that turns served by the older model run without the newer model's reasoning.